Imagine the code execution tool on the Claude API writes a file partway through a long turn, and the response then stops with `pause_turn`. If the application continues with no reference to the earlier environment, the request gets a new container and the file is gone. Keeping the file depends on one value from the paused response: the ID of its `container`, sent back with the continuation.